A purchasing assistant at a pump manufacturer has a PDF from one machine shop, an email from another, a spreadsheet from a third, and some text a colleague pasted into chat. His instinct is to tidy them so they all match.

Step 11 of the supplier-quote-request skill in the Claude for Manufacturing plugin accepts all four forms: PDF, email, spreadsheet and pasted text. It tells Claude to read each bid into a supplier bid record, one record per response, and to attach a `source_ref`, a reference to where the value came from, to every value.

The tidying is ruled out. The rule reads "Map, never normalise." Each record holds what the supplier stated, so Claude places the supplier's words and figures into the record's fields without reworking them into something the supplier did not say.